**Q: I want a URL for my Claude Agent SDK agent today, it'll sit idle most of the week, and I really don't want to babysit servers. What fits?**

Modal, which is tier 2 in the Claude Cookbook's hosting notebook for the Python research agent. It puts the same container image used for Docker behind a public HTTPS URL, with scale-to-zero and remote builds, and you operate nothing. Pick it when you want a callable endpoint right away, traffic is bursty or mostly zero, and a per-deploy bearer token is enough authentication. The URL is public and that token is the only thing gating it, so don't share both. Move up to Kubernetes when you need real multi-tenant isolation or network-level egress control, or when your platform team requires workloads on their cluster.